`write:claude_tag` is the scope that lets an Enterprise Admin API key edit a Claude Tag Bundle's allowed or blocked domains. Domain management arrived in the Claude Tag API on December 22, 2026, and existing keys with that scope could use it. The domain endpoints were released in beta, for Claude Enterprise organizations, and a request to them has to include the `experimental-claude-tag-2026-10-21` beta header.